Pages of a lesson package could drift apart if the same content were typed separately on each. In the `k12-lesson-plan-creation` skill from anthropics/k12-teacher-skills, anything used on two or more pages is therefore stored once in the `shared` block of `lesson.json`, under an author-chosen key such as `prices_table`, while single-page content may stay inline. A document retrieves a given key no more than once, and a label turns the retrieved text into a one-line numbered item:

```json
{"type": "from_shared", "key": "p1", "label": "1"}
```

The block doing the retrieval is `from_shared`.